A session with no repository mounted has no `.claude/skills/` directory to discover skills from, so a skill needed there must come another way. The same goes for a skill shared by a whole organization across many repositories, or one whose versions shouldn't be tied to a codebase. In the Claude Managed Agents beta, these needs point to the Skills API, where the skill is set on the agent in Python as `skills=[{"type": "custom", "skill_id": ...}]`.